Remove Slack Channel (DELETE `/v1/organizations/claude_tag/slack_channels/{id}`), a beta Claude API endpoint for Claude Tag, is not a way to keep Claude out of a Slack channel. The removal deletes the channel's own `enabled: false` together with its other settings. From then on the channel inherits again, and Claude's next use of it can set it up anew, under a new identifier.